Rosa leads IT at a logistics company on Claude Enterprise. Her staff use Claude chats, Claude Cowork and Claude Code, and she has been copying settings from each into a spreadsheet to judge whether the setup is sensible. The spreadsheet has no baseline to compare against.

The security center gives her that baseline. It is a page in Organization settings for Claude Enterprise that sets the organization's Claude settings beside Anthropic's recommended configuration across chats, Cowork and Claude Code, so the whole review happens in one place. It is designed for the people responsible for the configuration: Claude Owners, and the IT and security teams who review how Claude is set up. With access, Rosa opens her account menu in Claude, chooses "Organization settings," and selects "Security posture." The comparison is guidance from Anthropic and does not certify anything.